**Why `/notes-archive/todo.md` is missing from a `/notes/` listing**

Suppose a memory store holds `/notes/todo.md` and `/notes-archive/todo.md`, and a listing filtered on `/notes/` returns only the first. That is the expected result: matching works on complete path segments, and `notes-archive` is a different segment from `notes`. The filter at work is `path_prefix` on List Memories (Claude API beta, Amazon Bedrock), whose value is required to have a trailing `/`.